**Enabling several betas from the command line**

Someone working in the Claude Platform CLI may need more than one experimental Claude API feature on the same request. One option is to give every feature its own flag, as in `--beta feature1 --beta feature2`. The shorter option joins the names with a comma behind one flag, as in `--beta feature1,feature2`. Either way, the flag that carries beta names is `--beta`.